**Q: I already have a routine for shortlisting genes from the literature, and I just want Claude to follow it. What does that kind of prompt look like?**

Write your usual method out as instructions. The Claude Academy course AI Fluency for Scientists (beta) gives this steps-style prompt about primary cilia, the antenna-like structures on cells:

```text
Search for recent review papers on primary cilia formation in human cells. List the genes they mention. Rank the genes by how many papers mention them. Give me the top 15 in a table, with a one-line reason and a citation for each.
```

Each sentence is one action: search, list, rank, report. Claude then does the job the way you would, only faster. Steps suit cases where the method matters, while describing the outcome leaves Claude room to find a better method.